**I registered an external key on Claude Platform on AWS. When does it actually get checked?**

Validation happens when you attach the key to a workspace. The external key endpoints at `/v1/organizations/external_keys` are the Admin API's way of handling customer-managed encryption keys (CMEK), and on Claude Platform on AWS they let you register, get, list, update and delete keys.

Don't carry that sequence over to Claude Models on Google Cloud (Anthropic managed) unchanged. The path is identical there, and the operations are create, get, list, update and delete. To verify and attach a key on that platform, follow the CMEK setup procedure for Google Cloud KMS. On either cloud, call the endpoints at the platform's base URL with the platform's credentials.